A novelist wants fresh ideas that aren't shaped by the notes Claude has kept about her earlier drafts. She pauses memory in Claude Desktop on third-party (3P), keeps typing in the conversation she already had open, and still sees an old character detail come up.

Chat does not use memory while memory is paused, but a conversation that is already open doesn't always stop at once. For a clean brainstorm, she should start a new Chat conversation during the pause instead of continuing the open one.

She should also know what happens when the pause ends. In Claude Desktop 20.24353.0 or later, a conversation that begins during a pause uses memory once the user turns memory back on. On that version, if she resumes memory and returns to the brainstorm, Claude uses memory in that conversation from then on.